**Three mornings, one identical timestamp**

An operator fetches a customer-owned storage bucket from the Claude Admin API each morning and sees the same health value and the same check time three days running. No storage event has come from Claude API organization webhooks (beta) either. That quiet can't be read as good news: Anthropic's daily check isn't reaching a result, the health value is left over from an earlier check, and both the failure and recovery events might be missed meanwhile. The IAM roles that grant Anthropic access deserve a look, because removing or editing one can produce this state. The field that exposes it is `status.last_checked_at`.